Administrators who need to watch their organization's usage and spending on the Claude Platform from code can do so through the Usage and Cost API. If the need is instead to look up organization information, the Admin API has an endpoint for that purpose. Both capabilities date from the same day, August 18, 2025, when Anthropic released them.